**Q: I assumed Claude's ClinicalTrials.gov connector only returns study records, so I've been compiling lists of doctors and sites by hand. Is there a better way?**

There is. The connector includes a tool for people and places, `search_investigators`, which identifies the principal investigators and research sites conducting trials in a given therapeutic area. It returns investigator names, roles, institutional affiliations, facility locations and associated trial information.

The tool serves two purposes: site selection and investigator verification. To use it, describe the therapeutic area to Claude, for example:

```
Find principal investigators at academic medical centers conducting immunotherapy trials
```